To make things smoother, Lucía proposes that her team's assistant app, a Model Context Protocol (MCP) client, should log in to a third-party calendar service itself and hand the resulting token to the MCP server.

SEP-1036, the MCP proposal created 2025-07-22, explains why the client should not do this. If the client obtains user tokens from a third-party authorization server, the MCP server becomes a token passthrough server, which is explicitly forbidden. Payments have a similar problem: the client would need to perform PCI-compliant payment processing, which is not a desired requirement for MCP clients.

URL mode elicitation is the fit. The server sends an `elicitation/create` request with `mode: "url"`, the user completes the step in a browser, and the client only gives the user context about the URL. SEP-1036 is a Final historical record, so Lucía should check the current MCP specification too.